# Questions and answers: the `mcpServers` field in Claude Code subagents

**What does the field do?**
It gives a subagent, an assistant that works in its own context window, access to MCP servers that aren't available in the main Claude Code conversation. The field is a list in the agent file's frontmatter. Each item is either a full inline server definition or a string naming a server already configured in the session.

**Should a server go in `.mcp.json` or inline in a subagent?**
Define it inline when you want the main conversation to stay free of it. A server declared in the subagent's `mcpServers` rather than `.mcp.json` stays out of the main conversation entirely, so its tool descriptions use none of that context.

**Is there a new format to learn?**
No. An inline definition follows the schema of `.mcp.json` server entries and is keyed by the server's name:

```yaml
mcpServers:
  - playwright:
      type: stdio
      command: npx
      args: ["-y", "@playwright/mcp@latest"]
```

**Which server types work inline?**
Four are supported: `stdio`, `http`, `sse`, and `ws`.

**Does `--strict-mcp-config` remove a subagent's inline servers?**
It covers servers declared in subagent frontmatter, as do `--bare`, enterprise managed MCP configuration, and the `allowedMcpServers` and `deniedMcpServers` policies. It leaves alone the servers you pass inline with `--agents` or the SDK `agents` option, which count as explicit caller input.

**Can a subagent defined through `--agents` avoid managed-settings restrictions?**
It can't. Those restrictions apply to all subagents, whatever way they are defined.